A technical writer has built a helper agent in Claude Code for editing manuals, and over time he has listed 40 skills for it to load at the start. A few names appear twice by accident. He asks whether all of them still load and whether the extra ones are lost.

His helper is a subagent, an agent that works apart from the main conversation, and its list is the `skills` field. Claude Code 2.1.295 changed subagents to preload at most 32 skills from that field, each once. A repeated name does not load twice, and a list of more than 32 distinct skills is not fully preloaded.

The remainder are still reachable on one condition: a subagent that has the Skill tool can invoke the rest.